**`ant` CLI 2.0.0 dropped some flags and output fields. Is that a bug?** My shell scripts broke, and all I did was upgrade.

It's intended. Earlier Anthropic SDK and `ant` CLI versions sent `anthropic-version: 2023-06-01` with every request. CLI 2.0.0 and the matching SDK majors, such as Python 2.0.0 and TypeScript 1.0.0, send `2026-10-21`, and so do their Amazon Bedrock and Google Cloud clients. You inherit the API's breaking changes: removed parameters like `temperature` and old response field names are gone from CLI flags, CLI output and SDK types. Update the scripts to the new names. On Bedrock, `2026-10-21` is available only for Claude 4.7 and later models, so SDK calls to models numbered 4.6 or lower should stay on your current SDK version.